Auditing `.claude/skills/` is the check to make before mounting a GitHub repository with external contributors on a Claude Managed Agents session. Skills in that directory are loaded as agent instructions, so an injected instruction can be acted on. Session tools give it real capability: `bash` executes shell commands and `web_fetch` retrieves content from a URL. The broader rule is to mount only repositories that you trust.